Stallholders at a farmers' market change every day, so the market's shopper bot uploads a fresh stall map each morning. A hand-written timer removes yesterday's map, and it sometimes fails to run.

Claude Platform's Files API can give an upload its own lifetime. In the TypeScript SDK (0.119.0 or later, no beta header), `expires_in_seconds` goes beside `file`, and 86400 means one day:

```typescript
const temporary = await client.files.upload({
  file: await toFile(fs.createReadStream("stall-map.pdf"), undefined, {
    type: "application/pdf",
  }),
  expires_in_seconds: 86400,
});
console.log(`Expires at: ${temporary.expires_at}`);
```

The countdown starts at upload, and the value can't be changed afterwards. Two cautions apply. A Messages API request that references the map once it has expired fails, so the bot must switch to the new file's ID in time. Expiry is also not a guaranteed-deletion control, and data handling shouldn't lean on it as one.